**`/research-start`**

`/research-start` is the research command in Anthropic's Claude for Law School Clinics plugin. It gives leads and frameworks for the student to verify and develop, and it explicitly does not provide legal citations as authoritative. The plugin's README describes this limit as "both an ethical safeguard and a pedagogical feature": students still learn to research and use judgment, but they start from a better place.